**Postmortem: a "thinking off" switch that broke Claude API calls**

*Summary.* A support-drafting tool gained a settings panel with two controls for Claude's thinking blocks, the reasoning content that a response can contain alongside its text. One control switched thinking off, and the other set a token budget. Every request that used either control against Claude Sonnet 5.6 came back as an HTTP 400 error.

*Cause.* The switch sent `disabled` in the `thinking` parameter, and the budget control sent `budget_tokens`. Claude Sonnet 5.6 rejects both. Claude Opus 5.5 and Claude Opus 5.6 behave the same way: these three models accept adaptive thinking and no other setting.

*Why the team got it wrong.* The budget control was copied from code written for an older model, where `thinking: {type: "enabled", budget_tokens: N}` is the correct form. The form depends on the model generation. Fable, Mythos 5/5.1/5.2, Opus 4.6 and later, and Sonnet 4.6 and later use `thinking: {type: "adaptive"}`.

*A rejected fix.* One engineer proposed dropping `thinking` from the request to turn the feature off. The errors would stop, but thinking would not be disabled. On Opus 5+ and Sonnet 5+, a request with no `thinking` parameter runs in adaptive mode, exactly as if `{type: "adaptive"}` had been sent.

*Resolution.* The product goal was only to keep reasoning off the screen, and the defaults already achieve that. The `display` field of `thinking` defaults to omitted on Sonnet 5+, Opus 4.7+, Fable 5/5.1/5.2 and Mythos 5/5.1/5.2, which leaves the thinking text empty. The team removed the budget control and relabelled the switch "Show reasoning". In the tool's Python code it now chooses between two values:

```python
hidden = {"type": "adaptive"}
shown = {"type": "adaptive", "display": "summarized"}
```